**Q: My PR has been bounced out of the merge queue several times on a really busy day. Should I be filing an infrastructure incident?**

Probably not, going by the fictional example merge-queue reference in Anthropic's On-Call Kit (anthropics/oncall-kit). When one PR is evicted repeatedly and its base is racing a high-merge-rate window, the correlation table says the usual cause is rebase churn, meaning the PR keeps going stale mid-flight. The suggested response is for the author to merge during a quieter window, and the reference says it is "not an infra incident." Note the row's weak support: it is marked as seen 1× and unverified, citing the fictional incident INC-119.